A doctoral student on a Claude Max plan gets an email saying the workspace holding his thesis material is about to move. He starts copying chats into a text file by hand, afraid of losing months of discussion.

The email concerns the new version of Claude projects (beta). Anthropic has started moving existing projects for some Pro, Max, and Ultra users, and nothing is lost or deleted in the move. His instructions, files, full chat history, and scheduled tasks come along, and he picks up where he left off. He got notice because Anthropic emails users who used an existing project within the last 30 days before moving their projects. Other existing projects in chat and Cowork stay on the current version for now and move as the rollout expands.

He should keep the original project afterward: deleting it permanently deletes its chats, which also vanish from the new project.